**We're adding a new engineer to our API workspace with the developer role. What will they be able to do with the vaults we already have?**

They can use them, but they can't see the secrets inside. Vaults in Claude Managed Agents (beta) are scoped to the API workspace, not to the person who created them. Anyone with developer+ role in that workspace can create vaults, attach vaults to sessions and read vaults. Reading returns metadata only: secrets are write-only, so the stored values can't be read back by the new engineer or by whoever originally saved them. Keep in mind that attaching is real access, because an agent in a session with the vault attached can do whatever the stored keys permit.